**I turned off "Switch models when a message is flagged" thinking Opus would then just answer everything. Now my chat pauses instead. Did I break something?**

Nothing is broken. That toggle controls automatic model switching, not the safety checks themselves. With switching off, a request to Claude Opus 5.6, Opus 5.5, or Opus 5 that would otherwise fall back to a less capable model pauses the conversation, and no model change happens. From the pause you have two options. You can edit your message and retry on the Opus model, or you can manually send the same message to a less capable model.